**I'm putting together a cost sheet for my team. I have Claude Mythos 5 down at the same token price as Claude Fable 5. Did I get that correct?**

Yes, Anthropic's two models carry identical prices. Claude Fable 5 (`claude-fable-5`) and Claude Mythos 5 (`claude-mythos-5`) each cost $10 per million input tokens, which are the tokens sent to the model, and $50 per million output tokens, which are the tokens it generates. An output token therefore costs five times as much as an input token. At those rates, 2 million input tokens and 1 million output tokens come to $70 on either model. Access does differ, since Mythos 5 goes to Project Glasswing participants.